A financial institution that has run AI experiments and now wants agents in production has to satisfy its own compliance, security and performance standards. Anthropic wrote a guide for institutions at that stage. It pairs Claude with Amazon Bedrock, whose fully managed generative AI infrastructure handles deployment, and demonstrates how to build agents that are secure and scalable. The document is Anthropic's financial services guide to building autonomous AI agents.